A 403 `permission_error` is the response to look for once an organization's IP allowlist (beta) is on, because it can mean that a request came from an address outside the listed ranges. Monitor your applications for it and add whichever address was overlooked. Remember jobs on a daily or weekly schedule. Claude Enterprise organizations have one more check: ask users on every network to confirm that Claude still opens for them.